**Q: I heard Claude can do bookkeeping with Intuit now. What came out, and when?**

A: On December 8, 2026, Anthropic launched two plugins for Claude that it built in partnership with Intuit. One is QuickBooks in Claude, which business owners use to work on their own books. The other is Intuit Accountant Suite, released in beta, which accountants use to manage their clients' books. The pair is meant for small business owners and the accountants who serve them. With either plugin, Claude does bookkeeping work such as categorizing transactions, and a person approves the changes before they are saved.